One payment link and nothing else to act on, in a brief message that neither lectures nor recites policy, is part of what makes an overdue-invoice email to a good-paying customer work, according to an example from Anthropic. The explanation lists "Single call to action — one payment link" alongside keeping the note short. These points are found in the gentle-reminder example of the invoice-chase skill, which ships in the Small Business plugin.